**The MCP Inspector puts the developer in Claude's place**

The MCP Inspector, a testing tool for MCP servers, lets a developer do what Claude normally does: pick a tool from the server's list and choose its inputs. The server returns exactly the result it would send Claude. Because Claude isn't involved, a wrong result points to one place. If `find_available_rooms` misses a free room in the Inspector, the bug is in the MCP server. Call each tool yourself in the Inspector before you connect the server to Claude.